**Need every new Claude Code session behind our gateway to start on the same model, regardless of upgrades. Which variable?**

Use `ANTHROPIC_DEFAULT_MODEL`. It sets the model that new Claude Code sessions start on. Otherwise the starting model is built into each Claude Code version and can change when developers upgrade, with no error to flag it. The variable requires Claude Code v2.1.236 or later, so check which versions your developers run, especially if you hold them at an earlier release with a version pin. What aliases such as `opus` and `sonnet` resolve to is a separate matter, handled by the `ANTHROPIC_DEFAULT_*_MODEL` variables such as `ANTHROPIC_DEFAULT_OPUS_MODEL`. Whichever model you choose, your LLM gateway must route its name to an upstream model.